Colleagues who received a link to an artifact made in Claude Cowork before August 19, 2026 don't need a replacement link when the owner updates it. The link they already have leads them to the new version. This happens when the owner republishes the live artifact, as such artifacts are called, as a new artifact. During that step the dialog displays the link that was shared previously.